A backend engineer at an online language school wants to pull live lesson audio out of Zoom. She is sketching the system and assumes that one socket will carry both the login and the sound.

The zoom-rtms skill, part of the partner-built Zoom Plugin in the anthropics/knowledge-work-plugins repository, describes a different design. Zoom Realtime Media Streams (RTMS) uses two separate WebSocket connections. The Signaling WebSocket is the control plane: it handles the authentication handshake, heartbeats and start/stop. The Media WebSocket is the data plane, and it carries the actual audio, video, transcript, chat and screen share.

Her sketch therefore needs two connections, with the lesson audio arriving on the media one. The skill calls this a two-phase WebSocket design, marks the topic as critical, and points to `concepts/connection-architecture.md` for the details.